A newsroom's tools team runs a dozen agents on self-hosted Claude Managed Agents. A few of them research stories, and the rest do routine chores such as tagging archive photos. The daily automated review of sessions costs more than the team planned, and the lead would prefer to spend that money on the research agents.

This review is risk detection, the self-hosted Managed Agents feature whose checks review agent sessions. An administrator can control its spend by selecting fewer agents to review. Here, the administrator keeps the research agents selected and leaves out the photo-tagging ones.

Narrowing the selection helps because each review calls Claude Haiku 5.5 through the server's inference provider, which bills for the calls. Once a check with the smaller selection finishes, the administrator can see its cost on the **Risk detection** page.